A team that wants its users to sign in through Claude should expect that endpoints, parameters, and behavior may shift after the integration is built, and that the software might not be fit for production. These cautions follow from the feature's status: signing in with Claude is prerelease software that Anthropic classifies as a Beta Service. The terms that cover it are the Service Specific Terms together with the customer's agreement with Anthropic, for example the Commercial Terms of Service.